Up to 80% less time on initial incident triage was the reduction that early observations at Ramp suggested was possible, according to Anthropic's customer story. The saving would come from sparing on-call engineers the manual work of assembling data from several places before they can understand a complex system issue. Ramp, a financial operations platform, was pursuing it by connecting its observability stack through Model Context Protocol (MCP) servers to Claude Code.